**The "add duration to date time" tool**

"Add duration to date time" is one of the custom tools in the reminder project of Claude Academy's "Building with the Claude API" course. A custom tool is a capability that the developer implements and Claude calls, and this one adds a span of time to a date time. It exists because, as the course explains, Claude doesn't always handle time-based addition well, especially when looking many days into the future. The tool gives Claude a reliable way to do that calculation.